**Q: I'm moving a workflow from plain Messages API calls into Claude Managed Agents. Where does my `speed` setting go now?**

It moves onto the agent's model object. The name and value don't change, only the location:

* **Managed Agents:** put `speed: "fast"` on the model object that belongs to the agent.
* **Messages API:** put `speed: "fast"` on the request you send.

Either way you are turning on fast mode, which runs the same Claude model with a faster inference configuration and yields up to 2.5x more output tokens per second at premium pricing. Make sure the agent uses a model that supports fast mode, such as Claude Opus 5.5 (`claude-opus-5-5`), because support and status differ from model to model.